**Q: Could someone paste a minimal TypeScript example of delivery tracking for messages sent to a Claude Managed Agents session? And does the SDK link them to my local copies?**

Branch on `processed_at` while iterating the session's event stream. It is `null` while a message is queued and holds a timestamp once the agent has processed it.

```ts
for await (const event of stream) {
  if (event.type === 'user.message') {
    if (event.processed_at == null) onQueued(event.id)
    else onProcessed(event.id, event.processed_at)
  }
}
```

`onQueued` and `onProcessed` are your own functions. The same check drives pending and acknowledged state for anything else you send.

The linking is left to your application. To match an optimistic message (one drawn locally before confirmation) to the server-assigned `event.id`, apps typically use the return value of `events.send()` or FIFO ordering.